**`HTTPS_PROXY` and its `http://` prefix in an MCP tunnel stack**

The `HTTPS_PROXY` environment variable carries the forward proxy's address for a Claude Enterprise MCP tunnel deployed with Docker Compose. It applies only where the network has a forward proxy. Two parts of the tunnel stack must receive it: the tunnel client and the setup component, which can create the stack's certificates. Although the variable's name contains HTTPS, the address itself starts with `http://`:

```yaml
HTTPS_PROXY: http://proxy.example.corp:3128
```

Do not set the similarly named `HTTP_PROXY` variable.